**What `externalKeys.*` manages**

`externalKeys.create`, `externalKeys.get`, `externalKeys.list`, `externalKeys.update` and `externalKeys.delete` control an organization's encryption key registrations in Claude Models on Google Cloud (Anthropic managed). Creating and listing use `POST` and `GET` on `/v1/organizations/external_keys`. Reading, updating and deleting one registration use `GET`, `POST` and `DELETE` on `/v1/organizations/external_keys/{external_key_id}`. These permissions are checked on the Anthropic organization, and `roles/claude.admin` is the single predefined role that has them. That restriction applies to the read-only `get` and `list` too.